**Where do I send computer use requests?**

*I want Claude to click around a virtual desktop. Is that something I configure in Claude Managed Agents, or is there a dedicated endpoint?*

Neither. Claude Managed Agents doesn't currently offer the computer use tool, and the tool has no endpoint of its own. You call the Messages API at `/v1/messages` and declare the `computer` toolset (or an earlier tool version) in the request. For the toolset, this one entry goes in `tools`:

```json
{"type": "computer_toolset_20260801"}
```

That entry gives Claude 17 member tools, including `screenshot`, `left_click`, `type`, and `zoom`. It is a client toolset, which means that your application executes each call in an environment you control.